**Revealed: Account Intelligence for Healthcare Sales Inside Claude**

Revealed appears in the Claude marketplace under the tagline "Always-on sales intelligence for healthcare." Its listing describes it as an always-on account intelligence layer built for commercial teams that sell into healthcare and life sciences. The link between Revealed and Claude is a connector, which carries data from Revealed into Claude.

Once Revealed is connected to Claude, a user can pull three kinds of material without leaving their workspace. The first is the user's buying-group map. The second is the latest change signals on the user's target accounts and on the people in those accounts. The third is a set of next-best-action recommendations, delivered in ranked order.

The listing names three kinds of teams that use Revealed: Sales, Marketing, and RevOps. It also names four jobs these teams do with it. They run daily triage, they prepare for meetings, they prioritize accounts, and they ground their outreach in "a real, recent signal."

Data moves in one direction only, because the Revealed connector is read-only. It surfaces account and signal data from Revealed into Claude, and it never writes back to Revealed. It also never touches the user's CRM, email, or calendar. A seller who reads a ranked recommendation through the connector and decides to log it in the CRM or send a message about it would do that outside the connector, since the connector has no reach into those systems.